Which artifact does a Java project need for its cloud? With the Anthropic Java SDK, Microsoft Foundry has one answer, `anthropic-java-foundry`. AWS has two: Amazon Bedrock uses `anthropic-java-bedrock`, while Claude Platform on AWS uses `anthropic-java-aws` (beta). Google Cloud also has two: the Google managed form of Claude Models on Google Cloud uses `anthropic-java-vertex`, and the Anthropic managed form uses `anthropic-java-google-cloud` (beta). All five share the group ID `com.anthropic` and are added beside `anthropic-java`.